Anthropic's `stakeholder-summary` skill, in the commercial-legal plugin of the claude-for-legal repository, defines two simpler cases for its escalation reconciliation block. When all N approvers named by the upstream contract review have been routed, the block is a single line:

```markdown
**Escalation status:** [N] of [N] escalation targets routed.
```

When the upstream review surfaced no escalations at all, Claude is told to omit the block from the summary.